**Letting Claude see your files, messages, calendar, or code**

Suppose your documents are in Google Drive, your code is on GitHub, and your team's conversations are in Slack, and you'd like Claude to have access to that material. The same need comes up for data held in Microsoft 365 or exposed by an MCP server. The Claude feature that opens up these tools and their data to Claude is called Connectors.